Claude Desktop on third-party (3P) signs in for an LLM gateway as a public PKCE client, so it doesn't send a client secret. An identity provider application registered as a confidential (Web) client expects one. That mismatch is the usual cause when the browser shows "Connected" but the app says sign-in failed, or when the app displays `Token exchange failed (HTTP 401)`. Registering a public/native client resolves it.